`--debug` is a global flag of the Anthropic CLI (`ant`) that prints HTTP requests and responses to stderr. Redaction covers only a fixed list of request headers: `Authorization`, `X-Api-Key`, `Cookie` and a few others. Request and response bodies print in full, including prompts, uploaded files and vault secrets. So do response headers and any other request headers, such as a token set in `ANTHROPIC_CUSTOM_HEADERS`. Check the output before sharing it.

```sh
ant models list --format json --debug
```